**Subagent model choice and the cache trade-off**

A subagent on the Claude API, a nested messages loop with its own context, is an independent call. It can therefore be given a different model string from its parent, often a cheaper one such as Haiku. The price of that independence is prompt caching: the subagent begins from a fresh prefix and shares no cache with the parent. The pattern wins when the subtask's tool results are large relative to the parent's cached prompt.